**Q: If I switch `transcripts_storage` to `internal`, do the transcript copies just start going to Anthropic's storage instead?**

No. For `inference_data_privacy.transcripts_storage`, `internal` means no External Storage, so no more copies are made. That differs from `safeguards_storage`, where `internal` does send retained data to Anthropic's storage or to a cloud provider's.

In the Claude API's Update Workspace (`POST /v1/organizations/workspaces/{workspace_id}`, beta organization API), `transcripts_storage` sets where copies of the Workspace's transcripts and its cases go once the change takes effect. Cases are Anthropic's safety findings about those transcripts. Choosing `external` sends both to the External Storage named by `external_storage_id`.

Changing it requires the `anthropic-beta` value `efs-2026-10-01` and an OAuth token or an API key belonging to a user or service account. Omit the member to leave it unchanged.